A calendar-scheduling product has a `create_recurring_event` function with a fiddly input format, so its developer attached sample inputs to the definition. The catalog has since grown, and she wants this function loaded only when needed. She worries that the samples will be left behind and considers copying them into the system prompt.

No copy is required. On the Claude API, those samples are tool use examples, held in a tool's `input_examples`, and they work with the tool search tool, which lets Claude search a catalog and load only the tools it needs.

She can leave `input_examples` on the definition, add `defer_loading: true`, and keep sending the full definition in the `tools` array on every request. When Claude discovers the deferred tool through search, the API expands its `input_examples` along with its definition.